A backend developer has already split a long company report into a Python list called `chunks`. He wants to look up an incident by its exact ID, which his embedding-based search keeps missing.

The Claude Academy course "Claude with Amazon Bedrock" sets up BM25, a lexical search algorithm for exact keyword matching in RAG (retrieval-augmented generation) pipelines, with its `BM25Index` class in Python:

```python
# Create a BM25 store
store = BM25Index()

# Add documents to the store
for chunk in chunks:
    store.add_document({"content": chunk})

# Search the store
results = store.search("What happened with INC-2023-Q4-011?", 3)
```

The developer first creates the store. He then passes each chunk to `add_document()` as a dictionary with a `"content"` key, and finally calls `search()` with the question. BM25 prioritizes chunks that contain the rare incident ID.